When someone wants an interactive page for finding gaps in their knowledge, mapping the scope of something, breaking a task into parts that depend on one another, or laying out a concept map, the subject is learning, exploration or relationships. For requests of that kind, the playground skill of the Playground plugin (in anthropics/claude-plugins-official on GitHub) supplies a dedicated file, `templates/concept-map.md`, titled "Concept Map Template".